**The `user` message that answers a programmatic call**

In programmatic tool calling (Claude API, code execution `code_execution_20260120` or later), Claude's code invokes a tool and waits for the application's answer. That answer is a `user` message whose `content` array holds just the result:

```json
{
  "role": "user",
  "content": [
    {
      "type": "tool_result",
      "tool_use_id": "toolu_01",
      "content": "[{\"customer_id\": \"C1\", \"revenue\": 45000}]"
    }
  ]
}
```

Adding `{"type": "text", "text": "What should I do next?"}` as a further element of the array makes the message invalid.